**I think subagent forking in Claude Code is an opt-in feature I need to switch on first. Right?**

No, that's mistaken. Subagent forking is on by default in Claude Code, so there's no setting you need to enable before it works. Forking refers to starting a subagent with `subagent_type: "fork"`, which gives that subagent the full conversation and its prompt cache rather than a blank context. Because the feature is enabled out of the box, a subagent started with that type will carry over what you've already discussed. The default concerns the feature being available; the inheritance applies to subagents started with the `"fork"` type.